**Rechecking `configs` names against the gateway's tool list**

The names in an MCP toolset's `configs` entries need checking more than once. In Claude Managed Agents on Amazon Bedrock (beta), compare them with the AgentCore Gateway's tool list again whenever the gateway's targets or tools change. A target is what sits behind the gateway, such as an AWS Lambda function, and tool names take the form `<target>___<tool>`. An entry applies only with the tool's exact name, and a mismatch raises no error.